**Q: Will the MCP tool annotations group ship SDK support or a reference implementation?**

That is not its primary purpose. The MCP Tool Annotations Interest Group lists implementation work, meaning building SDK features or reference implementations, as out of scope. There is one allowance: such work may be explored in the group's experimental repository, `github.com/modelcontextprotocol/experimental-ext-tool-annotations`. The group's main job is to gather use cases, evaluate existing and proposed Model Context Protocol tool annotations, and write recommendations for Working Groups or for authors of SEPs, the proposals that change the MCP specification. If you want to see whether an annotation idea has been tried in code, that repository is the place to check.